Confirming the basic configuration of a Zoom UI Toolkit app takes two checks. One is comparing the enabled features against how the UI is expected to behave. The other is making sure three required values are all there: `videoSDKJWT`, `sessionName` and `userName`. Both checks make up the "Confirm Basic Config" step of the UI Toolkit 5-Minute Preflight Runbook, which ships with the partner-built Zoom plugin in the anthropics/knowledge-work-plugins repository.